A volunteer runs a rehearsal-scheduling bot for a community theater on the Claude API. After shortening the bot's prompt, she times it, finds the replies quicker, skims three of them and wants to call the change done. The project has no eval, meaning no scored set of test cases.

Without an eval, there is no way to check whether a latency change affected answer quality. `/claude-api latency-optimize` skips its question about how much quality can drop and says instead: "No eval, so quality can't be checked. I'll label results 'quality not checked'."

Her timings are still worth recording, under that label. The shorter prompt remains a proposal, because a change is called a win only when the project's eval shows that quality held and a measurement shows that the wait fell on this workload. Building an eval from real scheduling requests is what would let her confirm it.